On a restricted network where GitHub is out of reach, the way to get Claude Code plugins is to add the marketplace from a local path or an internal Git host. The reason is where the catalog lives: GitHub hosts the official marketplace, so any install from it, including the code intelligence plugins for TypeScript, Python, Go, and Rust, needs a network connection to GitHub.